Some text reaches the model in Claude Commerce Agents (the GitHub repository anthropics/commerce-agents) to be read as data, and that text gets sanitized and fenced. The mechanism is shared by both agent roles, the customer-facing shopping agent and the staff-facing merchant agent, so it lives in their common package, `commerce_common`. It is named `Fence` and is found in `fencing.py`, the same module that takes care of chip hygiene.